Moving Claude Code traffic from one provider to another can be done with no reconfiguration on developers' computers, provided those computers talk to one Anthropic-format endpoint that stays the same for every upstream. The change then happens in the configuration of the organization's LLM gateway, and the capability is called provider switching. The endpoint format is what decides it: when the gateway speaks a provider's own format, client settings become bound to that provider, and both Claude Code's requests and the defaults it applies differ.